**How do I set up a telemetry destination for my organization from Go, and then see which ones exist?**

Both operations in Anthropic's Go SDK (anthropic-sdk-go) live under `client.Organization.TelemetryDestinations`. `New` creates a destination by sending POST /v1/organizations/telemetry_destinations. It takes an `anthropic.OrganizationTelemetryDestinationNewParams` body and returns `(*anthropic.TelemetryDestination, error)`.

`List` sends GET to that same path and takes an `anthropic.OrganizationTelemetryDestinationListParams` query. Its result is a `*pagination.PageCursor[anthropic.TelemetryDestination]` along with an error.

```go
// client is the SDK client; ctx is a context.Context
// body is an anthropic.OrganizationTelemetryDestinationNewParams
dest, err := client.Organization.TelemetryDestinations.New(ctx, body)

// query is an anthropic.OrganizationTelemetryDestinationListParams
page, err := client.Organization.TelemetryDestinations.List(ctx, query)
```

Here `dest` holds the one destination you created, while `page` is the page of results that the listing call returned.